**Q: I assumed I'd need to write a Python class for each subagent in the Claude Agent SDK. Is that how they're defined? And how does the main agent know which one to call?**

A markdown file is enough. A subagent, meaning a specialist that the main agent delegates to through the Agent tool, can be defined in a file inside `.claude/agents/`. The Claude Cookbook's chief of staff example uses `.claude/agents/financial-analyst.md`.

The file has two parts. At the top is frontmatter with three fields: name, description and tools. The rest is the subagent's system prompt.

The description addresses your second question, since it helps the main agent know when to invoke that subagent. You still need `"Agent"` in `allowed_tools` in your Python `ClaudeAgentOptions`, and you should explain how to delegate in the main agent's system prompt or CLAUDE.md.